Dividing spend by cap works for only one of three kinds of Claude Enterprise member. Someone with a positive cap gets a meaningful `period_to_date_spend / amount` ratio. Someone with unlimited spending has no cap to divide by, and the Spend Limits API marks that case with `null`. Someone held to included usage only has a cap of `"0"` and should be treated as at the limit already. All three cases are read from the `amount` field on rows of `GET /v1/organizations/spend_limits/effective`.